**The two things a driver member is handed**

Two values reach each action you implement in a custom browser driver for Claude: the context of the call, and the action's input as a typed object. These actions are the members of your `BetaAbstractBrowserToolset20260801` subclass, part of the SDK browser toolset (beta, Python and TypeScript). To annotate an input, Python code imports its type from `anthropic.types.beta`, and TypeScript code imports it from `@anthropic-ai/sdk/resources/beta`. For a navigation, the type to import is `BetaBrowserNavigateInput`.